A freelance Python developer has an afternoon to stand up a prototype patient records API for evaluation. She would rather start from working models and routes than from an empty folder.

The fhir-developer skill in Anthropic's Claude for Healthcare plugin includes a quick start script that scaffolds a new FHIR API project with correct Pydantic v2 patterns. One command runs it, with the project name as the argument:

```bash
python scripts/setup_fhir_project.py my_fhir_api
```

The result is a FastAPI project containing three things: Pydantic v2 models, helpers for OperationOutcome (the FHIR resource used for error responses), and Patient CRUD endpoints for create, read, update and delete. The plugin is marked experimental, is provided as-is for evaluation against test or sandbox systems, and is not validated for clinical use, so she keeps the prototype on test data.